**Q: I've locked our Claude Code domain allowlist with `allowManagedDomainsOnly`. That takes care of all web access from local sessions, including WebFetch, correct?**

Not WebFetch. Anthropic's enterprise guide to securing coding agents (November 23, 2026) notes that the domain list covers shell commands, so the WebFetch tool has to be limited with its own permission rules.

For shell commands in local sessions, two managed settings are involved. `sandbox.network.allowedDomains` holds a managed list of approved sites, and in the baseline configuration developers can add to it. Setting `allowManagedDomainsOnly` moves to the locked configuration, in which only the admin's list counts. Having set that, you still need the separate permission rules for WebFetch.